When sample questions and their SQL are added to a Text to SQL prompt for Claude, one workable order is the `<schema>` block first, then the pairs inside `<examples>` tags, then the user's question inside `<query>` tags. The closing instruction stays as it was without examples: provide only the SQL query, enclosed within `<sql>` tags. The Claude Cookbook's Text to SQL guide, published September 23, 2024, follows this few-shot layout in the Python function `generate_prompt_with_examples(schema, query)`, where `schema` is the text description of the database:

```python
user_query = "What are the names and salaries of employees in the Marketing department?"
prompt = generate_prompt_with_examples(schema, user_query)
```